Two switches affect analytics from mods in Claude Code, and they differ in reach. Setting `DISABLE_TELEMETRY` stops Claude Code's own analytics along with the built-in mod that sends the records some mods log. Using `/plugin` to disable only that mod keeps Claude Code's own analytics on. The mod, a plugin included with Claude Code that is active wherever those analytics are, is `cc-plugin-telemetry`.